**The MCP TypeScript SDK v2 testing page**

`https://ts.sdk.modelcontextprotocol.io/v2/testing.md` is the documentation page with more test patterns for servers built on v2 of the MCP TypeScript SDK. Among them are in-process tests without a subprocess. The Node/TypeScript SDK v2 guide of Anthropic's mcp-builder skill points to this page after its own example self-check script, which does use a subprocess: it starts the built server over stdio and calls its tools as a client would.